For a wine-pairing app, a developer hand-writes a sample exchange to show Claude the house style, then worries that the invented reply is the kind that newer models reject.

```python
messages = [
    {"role": "user", "content": "Grilled salmon?"},
    {"role": "assistant", "content": "Try a light Pinot Noir."},
    {"role": "user", "content": "Mushroom risotto?"},
]
```

This request is fine, because position defines a prefill in the Messages API. Developer-written text in an `assistant` message is a prefill only when it is the last entry of `messages`. The Pinot Noir line sits in the middle, so it is ordinary conversation history, which doesn't have to come from Claude.

Appending `{"role": "assistant", "content": "Try a"}` at the very end would create a prefill. Claude 4.5 and earlier models that aren't retired continue such text, which fixes how the reply opens, for example in a set format or without a preamble. Other models return a 400 error.